Tomás, a product counsel, answers several requests a week from business teams that want a nondisclosure agreement. He is tired of copying each drafted reply into his mail program by hand.

He drafts these replies with `/legal-response nda`, part of Anthropic's Legal Productivity Plugin, designed primarily for Cowork and also working in Claude Code. The skill gives Claude this instruction: "If connected to email via MCP, offer to create a draft email with the response". MCP is the connection through which email would be linked, and the offer depends on that link being in place.

Two limits matter for Tomás. Claude offers the step, so he decides whether to take it, and what gets created is a draft email containing the response. The skill separately tells Claude to always present the draft response for his review before suggesting that it be sent.